Daily usage in the `us` geo, separated per model, takes one call. A Claude Console organization sends this to the legacy Usage and Cost API on Claude Platform:

```bash
curl "https://api.anthropic.com/v1/organizations/usage_report/messages?\
starting_at=2026-02-01T00:00:00Z&\
ending_at=2026-02-08T00:00:00Z&\
inference_geos[]=us&\
group_by[]=model&\
bucket_width=1d" \
  -H "anthropic-version: 2026-10-21" \
  -H "x-api-key: $ANTHROPIC_ADMIN_KEY"
```

A single request is enough because the usage endpoint lets filtering and grouping be combined: `inference_geos[]` does the narrowing to one data residency geo, and `group_by[]` does the splitting.